Saving tokens on Claude Opus 5 by disabling thinking has a side effect: the visible output can occasionally contain a tool call typed as plain text or stray internal XML tags. It is also usually the weaker trade, because at similar cost most tasks go better with thinking on and effort set to `low`. A developer concerned with cost should therefore leave thinking enabled and turn down the effort parameter, which is the main remedy for both artifacts.